While building settings for staff laptops at a home care agency, Tomás reads through the full list of options for the desktop app and copies two extra ones into his draft, `allowedEgressHosts` and `otlpEndpoint`. His agency is on Claude Enterprise and is preparing Cowork (local mode) for the HIPAA configuration.

Those two keys don't belong in his Claude Desktop policy, the set of settings that a device management tool installs on each macOS or Windows computer. The Claude Desktop configuration reference describes third-party deployments, and some of its keys, including `allowedEgressHosts` and `otlpEndpoint`, apply only to those deployments. The HIPAA configuration doesn't apply to Claude Desktop on third-party platforms. Tomás removes both keys and starts from Anthropic's four-key sample: `forceLoginOrgUUID`, `isLocalDevMcpEnabled`, `isDesktopExtensionEnabled` and `otlpContentCapture`.